**Can skip-auth sit alongside a fallback credential?**

*Our egress proxy injects the Google token for Claude Models on Google Cloud (Anthropic managed). I'd like to turn off SDK auth but also pass a token provider just in case. Allowed?*

No. The skip setting can't be combined with the credential options, such as a token provider or a Google credentials object, so choose one approach per client.

When the proxy attaches the token, set the skip option, and the SDK client sends no `Authorization` header at all. Its name by language:

- Python: `skip_auth`
- TypeScript and PHP: `skipAuth`
- Go: `SkipAuth`
- Java: `.skipAuth()`
- C#: `GoogleCloudClientOptions.SkipAuth`
- Rust: `.auth(Auth::None)`

The `ant` CLI offers no equivalent setting for this platform.